The jurisdiction assumption in the `termination-review` skill (Anthropic's employment-legal plugin) states what the review takes as given: the employee's jurisdiction as stated in Step 1, the basic-facts step, and any defaults under Jurisdictional footprint in `~/.claude/plugins/config/claude-for-legal/employment-legal/CLAUDE.md`. It warns that employment rules, final-pay timing, release requirements and notice obligations vary materially by jurisdiction. The analysis may not apply as written if the employee works in a different state or country, or if choice of law is contested.